Chloe contributes to a repository whose shared `.claude/settings.json` turns on a formatter plugin for Claude Code. She doesn't want it, so she set it to `false` in `~/.claude/settings.json`, and it kept running.

Her edit is in the wrong file. For the `enabledPlugins` setting, project settings take precedence over a `false` in user settings. To opt out of a plugin that the project enables, she sets it to `false` in `.claude/settings.local.json`:

```json
{
  "enabledPlugins": {
    "code-formatter@team-tools": false
  }
}
```

Local settings are per-machine overrides, so her teammates keep the plugin. It is worth checking which settings enable a plugin before trying this. If managed settings enable it, the plugin stays on, since those override local settings.